# Troubleshooting: `403` or `ENOTFOUND` in a Claude Code scheduled task

**Symptom.** A run of a cloud scheduled task in Claude Code (research preview) fails to reach a host, and the log shows an error such as a `403` or `ENOTFOUND`.

**Likely cause.** The environment's network policy blocks the host. Every scheduled task uses a cloud environment, which controls network access, environment variables, and setup scripts. The task inherits that environment's network policy on every run, so starting the run again under the same policy meets the same block.

In the **Default** environment, access is **Limited** and **Allow package managers** is checked. That combination lets runs reach the default allowlist.

**Fix.** For one of your own environments, open the **Edit cloud environment** dialog and pick an option under **Network access**:

| Need | Setting |
| :- | :- |
| Specific extra hosts | **Limited**, with the hosts entered in **Allowed domains** |
| Extra hosts plus the default allowlist | The same, with **Allow package managers** checked |
| Unrestricted access | **Full** |

Click **Save changes** and close the **Edit scheduled task** dialog behind it. The change takes effect from the next run, so verify it with a new run.

**When this fix doesn't apply.** An organization-shared environment is read-only in that dialog, and an Owner edits it from **Cloud environments** in admin settings. For organizations with the unified HIPAA configuration applied, the default allowlist and these steps don't apply, and network access has its own procedure.